Reviewing a pull request for a pharmacy-technician study tool, a senior engineer stops at a backup entry whose speed is blanked out. The author says blank means slow. The reviewer thinks blank means nothing at all. Either could be right.

For server-side fallback on the Claude API, where another model takes a refused request, the effect of `speed: null` on a fallback entry depends on which beta the request sends:

- `server-side-fallback-2026-07-01`: `null` means standard speed.
- `server-side-fallback-2026-06-01`: `null` counts as not set. On a request with `speed: "fast"`, the attempt runs in fast mode where you have it on that model and its rate limit has room, and at standard speed otherwise.

The reviewer should check the beta name before approving. If the tool sends the June beta and needs standard speed, the entry should say `"standard"`.